**The "valid until" column**

An airline catering company keeps an inventory of every credential that its internal tools use, with a column for the date each one stops working. The developer who maintains the Claude usage dashboard can't find a date for its secret and considers guessing one year out.

No date exists. The dashboard reads a Claude Enterprise organization with an Enterprise Admin API key, a scoped credential for managing and reporting on that organization, and this kind of key doesn't expire. If the company wants it gone by a chosen day, someone has to replace it. Create a new key in claude.ai with every scope that the dashboard needs, switch the dashboard to it, and check that its calls succeed. Then delete the old key on the API settings page (**API** under **Organization settings**, https://claude.ai/admin-settings/api-access).